**Q: We use a Claude Managed Agents agent to review big batches of contracts, and overlooking a bad clause is expensive for us. How can I make the workflow run more thorough?**

Ask for a second look in the system prompt. In a dynamic workflow run (Managed Agents, beta), the agent writes the workflow from its prompt, so a line like this adds a review stage:

```text
In a run, use one agent per contract. Then have a second agent review every contract, not only the flagged ones, and look for what the first one missed. Anything that fails review is redone and reviewed again.
```

The pattern fits when a miss is costly: accuracy or completeness is stressed, or the job is a review, an audit or research. Expect about one more agent per contract, each of which uses tokens.